A ferry timetable app has a deadlock between two people. The cloud administrator won't build anything in AWS until she has a file with the right details in it, and the developer assumes he can't tell Anthropic about a bucket that isn't there yet.

His assumption is wrong for customer-owned storage, the Enterprise Frontier Safeguards (EFS, in beta) feature on Claude Platform that keeps a workspace's Sealed Safety Data in your own bucket. An Amazon S3 bucket can be registered through the Admin API before anyone creates it. The developer sends the planned AWS account ID, bucket name and region, and the Claude Console uses those registered details to fill in the setup file. An Organization Admin then gets that file from the Claude Console. If the file is what creates the bucket, the registered name must not match a bucket the company already owns.